**Comparing `keenable-web` and `keenable-deep-research`**

The Keenable plugin for Claude includes two skills, `keenable-web` and `keenable-deep-research`, along with a Keenable connector that connects to api.keenable.ai. Both skills work with Keenable, and the plugin's marketplace listing gives each one its own action and its own list of intended tasks.

| | `keenable-web` | `keenable-deep-research` |
|---|---|---|
| What it does | Searches and reads the web with Keenable | Runs multi-source web research with Keenable and synthesizes a cited answer |
| What it is meant for | Tasks that need current information, sources for a claim, documentation, release notes, news, prices, or the content of a known URL | Literature reviews, market and competitor analyses, due diligence, and detailed comparisons that one search can't cover |

The two lists of intended tasks are framed differently. For `keenable-web`, the listing names kinds of material that a task may need, such as a price, a news item, a set of release notes, or whatever sits at a URL that is already known. For `keenable-deep-research`, it names kinds of projects, such as a literature review or a competitor analysis.

The described actions differ as well. Searching and reading are the two verbs attached to `keenable-web`. The description of `keenable-deep-research` specifies research across multiple sources and ends with a synthesis step, in which the skill produces an answer that carries citations.